**I live in spreadsheets. Can I get Claude's financial model out of the chat and keep tweaking it, or do I have to rebuild it myself?**

No rebuilding is needed. Claude Opus 5.5 produces the financial model as downloadable spreadsheets, which can include adjustable inputs, Monte Carlo results, a Roth conversion schedule, a withdrawal sequence and year-by-year tax projections.

Open them in Claude for Excel to continue the work. There you can change an assumption, try a new scenario or extend the projections. For example, you might ask: "What happens to the withdrawal sequence if we get a 5% inflation year in 2029?" Review any strategy with a qualified financial professional before acting on it.